A car rental company's knowledge base sometimes lacks the final messages of Claude Enterprise cloud sessions. Its importer has a shortcut: when a session arrives again with a timestamp already on file, the download is skipped.

That shortcut causes the loss. When a Compliance API poll with `order_by=updated_at` returns a remote session again, an unchanged `updated_at` is no proof of an unchanged transcript, because the field can trail the activity. Handle each repeat in three steps. Deduplicate sessions on `id`, keeping the latest entry. Fetch the transcript again regardless of `updated_at`:

```bash
curl --fail-with-body -sS \
  "https://api.anthropic.com/v1/compliance/apps/sessions/remote/cse_01WpQrStUvXyZaBcDeFgHjK6/messages" \
  -H "x-api-key: $ANTHROPIC_COMPLIANCE_ACCESS_KEY" \
  -H "anthropic-version: 2026-10-21"
```

Then deduplicate the messages on their own `id`, such as `csev_01HjKmNpQrStUvWxYzAbCdE2`, so that messages already stored aren't written twice.